# OAuth over SSE Compared with Tokens over HTTP

Two ways for a Claude Code plugin to reach a Model Context Protocol (MCP) server by URL are SSE (Server-Sent Events) and HTTP (REST API). The file server-types.md, part of the mcp-integration skill of the plugin-dev plugin in the anthropics/claude-plugins-official repository, recommends SSE for cloud services and OAuth authentication, and HTTP for token-based auth and stateless interactions. It recommends stdio for local tools, custom servers and NPM packages.

## SSE with OAuth
No credentials appear in the configuration:

```json
{
  "hosted-service": {
    "type": "sse",
    "url": "https://mcp.example.com/sse"
  }
}
```

Claude Code runs the OAuth flow. It asks the user to authenticate on first use, opens the browser, stores the tokens securely and refreshes them automatically. If OAuth fails, the reference suggests clearing cached tokens, checking scopes, verifying redirect URLs and re-authenticating. A refused connection is a separate problem, diagnosed by checking the URL, the validity of the HTTPS certificate, network connectivity and firewall settings.

## HTTP with a token
The plugin author supplies authentication through `headers`:

```json
{
  "api": {
    "type": "http",
    "url": "https://api.example.com/mcp",
    "headers": {
      "Authorization": "Bearer ${API_TOKEN}",
      "Content-Type": "application/json",
      "X-API-Version": "2024-01-01"
    }
  }
}
```

Communication uses standard HTTP requests. According to the reference, tools are discovered with a GET, a tool is invoked with a POST containing its name and parameters, and results or errors come back as JSON. The type is stateless, so each request stands on its own.